**What has to happen first in a Zoom Video SDK for Linux app**

No SDK operation in the Zoom Video SDK for Linux may come before initialization: joining a session or using a helper waits until the SDK object has received its `ZoomVideoSDKInitParams` through `initialize()`. The Zoom plugin's video-sdk skill states this ordering as a requirement. The object that receives the call, the `IZoomVideoSDK` singleton, is produced by the SDK's entry point, `CreateZoomVideoSDKObj()`.

```cpp
// Create SDK object
IZoomVideoSDK* video_sdk_obj = CreateZoomVideoSDKObj();

// init_params is a filled-in ZoomVideoSDKInitParams
video_sdk_obj->initialize(init_params);
```